The Claude sign-in button in Claude Platform OAuth (beta) can carry any one of six phrases, and the developer picks among them:

- Sign in with Claude
- Sign up with Claude
- Continue with Claude
- Log in with Claude
- Link your Claude account
- Link your Claude identity

Anthropic's sample HTML for the button uses the first of these, "Sign in with Claude".